**From an Azure key to a passing check on Claude Platform**

Once your key is ready in Azure, the Claude Console has to learn about it and test it for CMEK (customer-managed encryption keys). The sequence under **Encryption keys** is:

1. Click **Add key**.
2. Type a **Display name**, choose **Azure Key Vault**, and click **Continue**.
3. Supply the key details and click **Add**.

Success shows as **Connected**, while **Connection failed** means troubleshooting is needed. You get either result by clicking **Verify** next to the new key.